One Zoom webhook Secret Token can appear in a `.env` file under two variable names. The webhooks reference of the partner-built Zoom plugin for Claude, in the anthropics/knowledge-work-plugins repository, lists `ZOOM_WEBHOOK_SECRET` as the required key and records an alternate name for that same token, also obtained from Event Subscriptions in Zoom Marketplace. The alias is `WEBHOOK_SECRET_TOKEN`.